**One request that clears tool results and gives Claude memory files**

To have the Claude API drop old tool results while Claude keeps notes it can read later, a single request must turn on both features. The notes come from the memory tool, declared in `tools` with type `memory_20250818` and name `memory`. The clearing comes from context editing, a beta feature configured through the `edits` list of `context_management`. With the Python SDK and Claude Opus 5.6:

```python
client = anthropic.Anthropic()

response = client.beta.messages.create(
    model="claude-opus-5-6",
    max_tokens=4096,
    betas=["context-management-2025-06-27"],
    tools=[{"type": "memory_20250818", "name": "memory"}],
    context_management={"edits": [{"type": "clear_tool_uses_20250919"}]},
    messages=[{"role": "user", "content": "Hello"}],
)
```